**Q: I added a site to `blocked_domains` on yesterday's session, but the agent's own configuration doesn't list it. Did the update silently fail?**

That's the expected result of a successful update. In Claude Managed Agents (beta), domain filters (`allowed_domains` and `blocked_domains`) are per-tool web settings. When you change them through a session update, the new values apply to the rest of that session, and the underlying agent isn't modified. The agent's configuration therefore still shows its original filters.

The filters are changed as part of the session's `agent.tools`, so the usual update rules hold: the session must be `idle` with no open workflow run, and the `tools` array that you send replaces the whole existing one. The Java and PHP SDKs spell the fields `allowedDomains` and `blockedDomains`; C# and Go use `AllowedDomains` and `BlockedDomains`.